An agent produced an odd result overnight: a customer support lead named Ji-woo finds that it sorted a batch of tickets into the wrong categories. The final output alone doesn't tell him where the reasoning went astray, and he wants to look back over the steps.

Meko, a plugin listed in the Claude marketplace, stores agent traces, which are records of what an agent thought or did. It keeps them in a visual portal, where users can view them. The traces cover both conversations and agentic work, meaning tasks an agent carries out. If the ticket-sorting agent's traces are stored in Meko, Ji-woo can open the portal and see what the agent thought or did during that run, rather than guessing from the miscategorized tickets alone.